Rosa runs IT for an architecture firm that manages Claude Desktop through the Enterprise Admin Console. Months ago she turned on a setting that keeps personal and outside accounts out of the app, and now staff are asking for exceptions. She can't remember where the setting lives.

The setting is the **Block other accounts after a member signs in** switch. Its controls are under **Desktop sign-in** in **Organization settings > Desktop 3P > Connection**. Rosa has two broad choices for unblocking. She can allow one more organization by adding it to the **Allowed organizations** list, or she can remove the block. Removal works at two scales: every device, by turning off the switch, or one device, by deleting a file on it. The console shows the switch and the list only to organizations that have ever turned the switch on or already have a saved list.